Kwame downloaded a community .blend file that generates procedural fences. He wants to adapt it, but the web of nodes means nothing to him, and his notes in a separate text document keep drifting away from the project.

The Blender connector lets Claude Desktop read that setup in the open scene and leave the explanation inside it. Kwame can ask:

```
Walk through the Geometry Nodes modifier on the active object. Explain what each node group does in the order data flows through them, and write your notes as frame labels inside the node editor so the explanation is saved in the file.
```

Because the notes become frame labels in the node editor, they stay with the file once he saves in Blender. The connector needs Blender running on the same machine as Claude Desktop, with the connection started from Blender.